**Q: I see outcome evaluation events among the Managed Agents stream types for Amazon Bedrock. So I can define outcomes there and track the verdicts?**

You cannot. Amazon Bedrock does not support outcomes, and sending `user.define_outcome` fails with a 400 error. When the error has details, `error.details.error_code` is `feature_unsupported_on_platform`.

The types are still defined in the Claude Managed Agents beta stream. `span.outcome_evaluation_start` marks the beginning of an evaluation cycle. An ongoing event is a periodic heartbeat that separates a running evaluation from a stuck one. `span.outcome_evaluation_end` carries the verdict and aggregate token usage. A `needs_revision` verdict means another cycle follows, while `satisfied`, `max_iterations_reached`, `failed` and `interrupted` are terminal.